Errors and misalignment cost more when work gets finished at a faster rate, and a higher rate of task completion is typical once AI agents join a team of people. That link between pace and cost is the reason Claude Academy, in its course "Building Effective Human-Agent Teams," calls it critical for a human-agent team to set the stage for success.